**The update went through. How do I confirm the ZDR mark stuck, and am I done?**

Look at `policy_attestations` in the update response; the mark for zero data retention (ZDR) eligibility appears there. In the Anthropic Python SDK, where `profile` is the value returned by `client.beta.user_profiles.update(...)`:

```python
print(profile.policy_attestations)
```

To check the mark at a later date, retrieve the user profile and send the same `platform-efs-attestation-2026-11-05` beta header that the update used.

You aren't quite finished. From now on, send that user profile's ID on each Claude API request made for this end customer. With access on and the mark in place, you then move their traffic to the workspace with ZDR.